Once a training file is on S3, starting Claude finetuning on Amazon Bedrock takes a job name, a name for the custom model, an AWS service role ARN, a base model identifier, hyperparameters, and S3 locations for the data and the output. In the Claude Cookbook's Python tutorial for Claude 3 Haiku from August 2024, all of these go to one `boto3` method, `create_model_customization_job`:

```python
role = "YOUR_AWS_SERVICE_ROLE_ARN"
output_path = f"s3://{bucket_name}/finetuning_example_results/"

bedrock = boto3.client(service_name="bedrock")
bedrock.create_model_customization_job(
    customizationType="FINE_TUNING",
    jobName="anthropic-finetuning-cookbook-training",
    customModelName="anthropic_finetuning_cookbook",
    roleArn=role,
    baseModelIdentifier=base_model_id,
    hyperParameters={"epochCount": "5", "batchSize": "4", "learningRateMultiplier": "1.0"},
    trainingDataConfig={"s3Uri": f"s3://{bucket_name}/{s3_path}"},
    outputDataConfig={"s3Uri": output_path},
)
```